A customer success manager looks after one slice of her company's customers, and she wants her questions answered about that slice rather than about every account in the workspace.

The account-research skill in the Common Room plugin handles this in Step 0, "Load User Context (Me)". It tells Claude to fetch the `Me` object, which holds the user's title, role, personas and segments. All queries then default to the user's own segments, which Common Room calls "My Segments". That default holds unless the user asks for a broader view, so if she wants results beyond her own segments she says so in her request. One lookup is wider from the start: when finding a specific account by domain or name, the skill searches the whole workspace and not just My Segments.